**Team conventions for Python code that calls the Claude Models API**

These rules apply to any module that reads Claude model metadata through the Python SDK. The Models API is the service that reports each model's limits and supported features.

**Rule 1: Copy model IDs exactly.** Do not guess an ID or assemble one from a family name and a version number, since the API answers an incorrect ID with an error. Prefer the alias when a model has one. When in doubt, query the Models API for the latest information.

**Rule 2: Match the call to the question.** Use `client.models.retrieve("<model-id>")` for a single known model and `client.models.list()` for the full set. TypeScript services use the same two method names.

**Rule 3: Iterate the list result itself.** The page object auto-paginates during iteration, in TypeScript as well as Python. Do not use `.data`.

**Rule 4: Use dots, never brackets.** All fields are typed attributes, `capabilities` included, and dictionary-style access raises `TypeError`.

**Rule 5: Expect `None` at two depths.** The `capabilities` object may be `None` as a whole, and single entries such as `context_management.compact_20260112` may be `None` inside it.

A compliant loop looks like this:

```python
for m in client.models.list():
    caps = m.capabilities
    if caps is None:
        print(m.id, "has no capability data")
        continue
    print(m.id, "structured outputs:", caps.structured_outputs.supported)
    if caps.context_management.compact_20260112 is None:
        print(m.id, "has no compact_20260112 entry")
```

Reviewers should reject `m["capabilities"]`, `caps["structured_outputs"]` and `client.models.list().data` on sight.